`mkdir -p /mnt/memory && chown <worker-user> /mnt/memory` prepares a host for memory stores in a Claude Managed Agents self-hosted environment. The command creates the mount path and gives it to the user that runs the SDK worker (Python, TypeScript or Go `EnvironmentWorker`), which must be able to create directories there.

```
mkdir -p /mnt/memory && chown <worker-user> /mnt/memory
```

Without that permission, the worker logs `cannot create the memory store's folder` and `the worker host must make this mount path writable`, then fails the work item.